With App Attest, an iOS or macOS app authenticates to the Claude API straight from the user's device, and the usage is billed to the developer's workspace. No API key is shipped inside the app, and the developer has no proxy server to run. One condition applies: App Attest authentication is available only for requests that the app sends to the Claude API at `api.anthropic.com`. Apps use it through the Claude for Foundation Models Swift package, which is in beta and requires the OS 27 betas.